Items B2 to B4 of Anthropic's binder-gauntlet skill profile charge, hydrophobicity and aggregation for each designed binder. B2 reports pI, net charge at pH 7.4, the largest positive and negative surface patches, and the interface His count for pH sensitivity. B3 reports the largest hydrophobic patch and a SAP-like score, separately for the binding face and the remaining surface, since the interface may be hydrophobic but the free surface should not be. B4 finds aggregation-prone stretches with a sliding-window heuristic, or Aggrescan3D/CamSol/TANGO if installed and licensed where required, plus low-complexity/poly-ion runs.